**Where's the setting to switch on Anthropic's safety filter for the Claude API? I remember it being something you opt into.**

You won't find one, because no additional opt-in filter exists. Anthropic runs real-time safeguards on Claude API inputs and outputs by default, so there is nothing for you to enable.

If you want further screening, you can add your own moderation layer in your application, and Anthropic's developer docs include moderation guidance. Two advanced safeguards that Anthropic suggests are using Claude for content moderation and running a moderation API against all end-user prompts before they are sent to Claude.